Mastercard Developers is a plugin listed in the Claude marketplace, at claude.com/marketplace/plugins/mastercard-developers. It connects an AI assistant to Mastercard's developer platform. The listing carries the short description "Up-to-date Mastercard APIs, docs, and guides" and offers an "Add to Claude" link that opens in a new tab. The listing refers to the plugin as a server.